**Slack instructions** and **Channel instructions** are the two Claude Tag settings for giving Claude standing instructions. Claude Tag is Claude working in a team's Slack channels, on Team and Enterprise plans. **Slack instructions**, found on the **Slack** page, apply to every channel. **Channel instructions**, found on one channel's page, apply to that channel only and add to what the channel inherits. Both pages are opened from the **Channels** tab at `claude.ai/admin-settings/claude-tag`.